**I disabled Computer access for our organization. Does that block SSH in the Claude desktop app?**

It doesn't. On Team and Enterprise plans, turning off **Computer access**, whether for the whole organization or a role, isn't enough to block SSH in the desktop app.

For chats and Cowork tasks, turn off **SSH in chats** in **Organization settings > Capabilities**, if you have that setting. Once Claude Science is set up, the same control also appears in **Organization settings > Claude Science** under the name **SSH**. Desktop app versions older than 18.57950.2 don't apply it.

Claude Code's desktop sessions take a separate step. To block SSH there as well, turn SSH sessions off in managed settings.